**Design note: a refusal retry path for a Claude Haiku 5.5 service**

Our service calls Claude Haiku 5.5 and needs a second attempt when that model declines a request. The platform's server-side fallback is unavailable for it: Claude Haiku 5.5 has no permitted fallback models, `fallbacks: "default"` leaves the refusal standing, and a `fallbacks` list fails with a 400 error. We will send our own retry to Claude Sonnet 5.5, with no credit token.

**Cost.** Claude Haiku 5.5 has no fallback credit, so the retry is charged in full for writing the fallback model's cache.

**Validation.** The fallback model checks a retry like any other request, which means model-dependent fields must be rewritten. Forced tool use is the main difference for us: Claude Haiku 5.5 accepts it and Claude Sonnet 5.5 rejects it. The retry builder also sets `model` to the fallback model's ID on our platform, picks `output_config.effort` from that model's effort levels, and uses async tools only if that model supports them.

**Thinking blocks.** A retry with no token may keep or strip earlier `thinking` and `redacted_thinking` blocks. They should stay when the fallback model can read them, and some models do read Claude Haiku 5.5's blocks. We will leave them in on every retry. If the target can't read a block, the API drops it, raises no error and doesn't bill it.

**Fast mode.** The builder deletes `speed: "fast"` if present, unless we have fast mode on the fallback model.